Client ID Metadata Documents come with a security obligation in Model Context Protocol (MCP) authorization, specification version 2026-07-28. An authorization server that implements them MUST consider the security implications detailed in Section 6 of the OAuth Client ID Metadata Document specification. MCP calls out three key considerations: protecting the authorization server from abuse, the risks of `localhost` redirect URIs, and trust policies that govern which metadata documents the server accepts.